Claude Sonnet 5.6 (`claude-sonnet-5-6`) and Claude Opus 5.6 both default to `medium` effort, and Messages API settings for thinking and tool choice carry over from the first to the second. Claude Opus 5.6 has higher input and output prices. Two tasks remain for the migration: check the data retention requirement of Claude Opus 5.6, and replace any Sonnet model that the code names as an advisor or as a fallback.